**Q: We're plugging a new vendor's API into our product. What will the product-legal launch review want to know about them?**

That triggers third-party interactions, category 5 of the Eight-Category Launch Review Framework in Anthropic's Product Counsel plugin (`product-legal`). Its key question is "New vendor, partner, or integration?" The review checks whether a contract exists, whether there is a data processing agreement (DPA) if data flows, and whether the third party's failure in uptime or security becomes your company's problem.

Three findings are listed as common: a new vendor without a DPA, an integration partner with different data practices, and an API dependency without an SLA (service level agreement). A launch with no new external parties skips the category automatically.